**Q: I keep my Zoom user-chat credentials and my chatbot credentials in separate env files, and I also have a .env at the project root. The root one should cover everything, shouldn't it?**

Don't count on it. The Team Chat preflight runbook in the partner-built Zoom plugin from anthropics/knowledge-work-plugins warns: "Do not assume root `.env` is enough." When credentials are split by mode, as yours are, the runbook tells you to verify that your server loads the actual mode-specific files at runtime. The files it names are:

- `project/team-chat-api/.env`
- `project/chatbot-api/.env`

The check is about what the running server really loads, so confirm that at runtime before you move on to deeper debugging of the Zoom Team Chat integration.